"Which version is final" and "who changed this number" are questions that people usually settle by going through folders or asking colleagues. Having an AI assistant automatically fetch the correct file version along with its full history is meant to remove that effort. This is the difference Rockhopper claims for Rockhopper MCP in the Claude marketplace, adding that users know exactly where every number came from.